**I've worked with forecasting platforms before. Which Mantic tools does Claude get for the forecasts themselves, including history and changes?**

Nine of the tools on Mantic's Claude marketplace listing deal with forecasts:

- `get_forecast`
- `list_forecasts`
- `inspect_forecast`
- `get_forecast_structure`
- `get_forecast_history`
- `get_forecast_cdf`
- `get_question_forecasts`
- `compare_forecast_changes`
- `explain_forecast_change`

For history, the name to look at is `get_forecast_history`, and the two with "change" in their names are `compare_forecast_changes` and `explain_forecast_change`. The listing gives the tool names without individual descriptions, but its summary says Mantic helps users inspect probabilistic forecasts and their reasoning, review historical forecasts, and examine cumulative probability distributions.